**Q: Checklist, please: what do I personally need before I can apply for EFS on Claude Platform?**

Three things are required to apply for Enterprise Frontier Safeguards (EFS, in beta) on Claude Platform:

- You hold the Organization Admin role in the organization that is applying. An individual account isn't able to apply.
- You also hold the Organization Admin role in every organization that is already linked to the applying one in the Verification Portal, Anthropic's site for applying to programs.
- You sign in with a work email address on your company's domain.

Check the second item early. If two organizations are already linked to the applying one in the portal, you need Organization Admin in all three.